**Code review: credentials in a Linked billing service that uses the Python SDK**

The service under review bills customers through Linked billing, a beta Claude API feature in which a back end calls the API as the developer's operator service account and names a customer's user profile so that the customer's Claude organization pays. It builds its client with the Anthropic Python SDK:

```python
client = anthropic.Anthropic()
```

The deployment notes say that the process sets `ANTHROPIC_IDENTITY_TOKEN_FILE`, `CLIENT_ASSERTION_FILE` and `ANTHROPIC_AUTH_TOKEN`, that both file variables point to one file, and that the client assertion is loaded at startup.

**Comment 1: remove the access token variable.** SDK and CLI code authenticates with the operator service account's federation settings, held in environment variables, with the federation JWT's file in `ANTHROPIC_IDENTITY_TOKEN_FILE`. `ANTHROPIC_AUTH_TOKEN` takes priority over federation, and so does `ANTHROPIC_API_KEY`. Unset both in this process. The access token in `ANTHROPIC_AUTH_TOKEN` is meant for cURL requests to the Claude API, so set it only where those run.

**Comment 2: split the shared file.** The client assertion is a different credential from the federation JWT. It is the JWT that your identity provider issues for the app's **Expected audience**, and it goes with requests to `auth.claude.com`. The two JWTs usually need different audiences, so give each one its own file.

**Comment 3: stop caching the assertion.** The JWT in the file named by `CLIENT_ASSERTION_FILE` rotates. Read the file again for every request to `auth.claude.com` and drop the startup load.

The client construction line itself needs no change.